Eighteen models can choose their own amount of reasoning per request, a feature called adaptive thinking, in one set shared by the Messages API and Managed Agents. By family, they are Claude Fable 5.2, 5.1, and 5; Claude Mythos 5.2, 5.1, 5, and Mythos Preview; Claude Opus 5.6, 5.5, 5, 4.8, 4.7, and 4.6; Claude Sonnet 5.6, 5.5, 5, and 4.6; and Claude Haiku 5.5. The platform with this lineup is the Claude API.